**Questions and Answers: What the Rivet Skill Took from Zoom's Samples**

*What is the Rivet SDK skill?*
It is part of the Zoom plugin for Claude, a partner-built plugin in anthropics/knowledge-work-plugins that helps with planning, building and debugging Zoom integrations. The skill covers Zoom Rivet, and its guidance was validated against Zoom's Rivet repositories.

*What was added to the skill as a result?*
Three things were incorporated. The first is multi-module port segregation together with webhook endpoint mapping, which concerns keeping modules on separate ports and knowing which endpoint receives event callbacks. The second is a set of auth patterns that are distinct by module. The third is a group of operational gotchas, derived from the samples, for ngrok and for OAuth install.

*Is there a fixed rule for the webhook endpoint?*
Yes. The validation confirmed that the `/zoom/events` suffix is required on the endpoint used for webhook callbacks.

*Did the skill adopt the samples' environment variable names unchanged?*
It standardized them, because the naming differs from one repository to another. The styles it recorded are `StS_*`, `WEBHOOK_SECRET_TOKEN` and per-module keys. The standardized names are listed in the skill's `environment-variables.md`.

*How do these two findings differ in kind?*
The skill files the `/zoom/events` suffix among the lifecycle patterns it confirmed. It files the variable naming among its contradictions and drift notes, the list of places where the samples and docs are inconsistent. A developer should carry the suffix over exactly, and can look up variable names in `environment-variables.md`.